**Checking code that reads Zoom Probe SDK reports**

During a Zoom Probe SDK upgrade, the report schema adapter and the downstream consumers of the report should be validated. That step is on the safe upgrade checklist in the Zoom plugin, a partner-built Claude plugin in the anthropics/knowledge-work-plugins GitHub repository. The plugin also warns that field names are not consistent: `basicInfo` varies with `basicInfoEntries`, and `supportedFeatures` varies with `featureEntries`. Its reference, "Probe SDK Versioning and Compatibility", calls this risk report object field naming drift.